Granularity guidance and quality patterns sit alongside the consent rules in the description of the Workflow tool, which runs parallel subagents in Anthropic's Python orchestration mode example for the Claude API. The granularity guidance helps the model size the fan-out. Three quality patterns are named: a verification wave, in which a second set of agents checks the first set's findings; a completeness critic, which hunts for what others missed; and multiphase sequencing, which runs phases as separate workflow calls.